If a Claude application already has a scoring function but no script to run inputs through it, only the script needs building, and the scoring function gets wrapped as it stands. In the reverse case, the existing script is adapted and kept. Test cases count as existing pieces too, even when they are an informal spreadsheet. The split between old and new parts is announced before coding starts, following the reuse rule of `/claude-api build-eval`.